Warp's PR review agent, which reviews pull requests, refines its own review criteria over time, according to the page for the webinar "How Warp builds self improving agents on Claude". The on-demand session on claude.com includes developer-focused walkthroughs of how the agent does this, as part of its deep dives on the PR review agent and social listening.